Yusuf, who markets a yoga studio, asks Claude to build a spring campaign with social designs. Part of the job comes back unavailable even though his design tool is connected, and he starts to suspect a broken installation.

The cause may be his subscription in the other tool. Some features of the Claude Small Business plugin, such as generating designs or staging sends, may need a higher plan tier in the connected tool. That is separate from the Claude plan the plugin requires, which is Pro, Max, Ultra, Team or Enterprise.

When something isn't available, the skill (the set of instructions running that task) tells him so and offers a workaround. Yusuf can read that message, then either follow the suggested workaround or check which tier he holds in the connected tool.